**Redeploy or restore: which one needs idle cleanup disabled?**

*We haven't decided how to roll back self-hosted Claude Managed Agents yet. I'd like to postpone the cleanup setting until we pick a method.*

There's nothing to postpone, since both methods need it off. Idle cleanup deletes a session's `/workspace` files once the session has been idle for a set time. It can remove files you still need in two situations: after any restore, and on release 0.17.x or earlier.

A redeploy runs the old release on the migrated database, while a restore brings back your database backup. You turn cleanup off even for a redeploy because a redeploy can end in a restore, which happens when the old release refuses the migrated database. Change both releases' files so that cleanup stays off whichever release starts.